An engineer at a startup asks a language model to write a complete configuration file in his product's own format, all in one response. The results keep disappointing him, even though the model handles ordinary programming well.

n8n met a similar problem. Its first approach to the AI Workflow Builder had the model generate a workflow's underlying JSON directly. "That turned out to be quite a big challenge for models," said JP van Oosten, Engineering Manager of n8n's AI team, in the Claude customer case study on n8n. One-shot generation required the model to understand the full schema, all node definitions and all connection logic simultaneously, nodes being the pieces from which an n8n workflow is assembled.

Van Oosten also pointed to exposure: "These models haven't seen more than maybe 10,000 n8n workflows, compared to millions of TypeScript code files."